**Choosing an idle timeout for schema-constrained streams**

A streaming client for Claude structured outputs should allow more than 30 seconds of silence before it treats the connection as idle. That figure comes from how the Claude API behaves when the schema-following output pauses for a long time: it fills the gap with `ping` events, and as much as 30 seconds can separate one from the next. Client code also shouldn't assume a fixed chunk size, because the pieces of a streamed structured output might vary in size.